**5-minute and 1-hour cache write prices**

The 5-minute cache write and the 1-hour cache write are priced differently in Claude prompt caching, and both cost more than normal input. A write with the 5-minute TTL (time to live) costs 25 percent more than base input tokens. A write with the 1-hour TTL costs 2x base input tokens. Cache hits go the other way and cost a fraction of the base input token price. That fraction is a multiplier set for each model, so no single read price holds across Claude models.